Sofia runs marketing operations on a Claude Team plan and has set up skills, plugins, and connectors in Claude Cowork on her desktop. She assumes she must rebuild them to use Claude beside web pages, and she can't find a button to record her clicks.

Nothing needs rebuilding. The Claude in Chrome side panel runs as a Cowork session on Max, Ultra, and Team plans, on Pro as the rollout arrives, and on Enterprise once an admin enables it. There, skills, plugins, and connectors behave the same way they do in Cowork on desktop. A skill she saves in the side panel can be run from any surface.

Recorded workflows, where Claude learns steps that a user performs, are the exception: they exist only in the classic side panel, and she can't switch back to it. On Team, she can record a skill in Claude for Mac instead.